**How would my ops dashboard learn that a scheduled agent got paused at 3 AM? Is there any kind of push notification?**

Yes, through webhooks. In Claude Managed Agents (beta), a scheduled deployment starts agent sessions on a cron schedule, and every change to its lifecycle emits a webhook event, whether the deployment was paused, unpaused or archived. These belong to the **Deployment events** group among the supported webhook event types. Your dashboard can react when an event arrives instead of repeatedly fetching the deployment's state. The outcome of each scheduled run is delivered as well, under a separate group called **Deployment run events**, where a `deployment_run` event carries the run ID as its `data.id`.